"Claude may stop connecting to some older servers" is a notice in Claude Desktop that gives advance warning of a security change. It doesn't report a fault: nothing is broken when it shows up. The notice also appears when none of an organization's servers is affected, so seeing it says nothing about whether a server needs work. Opening its **Details** window shows one of two titles, **Some servers may need an update** or **An upcoming change for some servers**. The related steps apply to Claude for Government and to Claude Desktop on third-party (3P).